**Giving a tool its inputs from the command line with the MCP Inspector**

A developer calling a Model Context Protocol (MCP) tool from a shell needs a way to pass named inputs one at a time. The MCP Inspector's command-line mode (`mcp-inspector --cli`) accepts them as `key=value` pairs and consults the tool's input schema to determine how every value is typed. The flag that carries each pair is `--tool-arg`, used alongside `--method tools/call` and `--tool-name`:

```bash
mcp-inspector --cli node build/index.js --method tools/call --tool-name mytool \
  --tool-arg key=value --tool-arg count=1 --tool-arg 'options={"format":"json"}'
```

Here `node build/index.js` is the stdio server command to spawn.